# Review: an organization-wide default Project for Claude Code usage reports

**The change.** A teammate wants Claude Code usage across the company reported under one claude.ai Project, and added this to a repository:

```json .claude/settings.json
{
  "attributionProjectPolicy": {
    "default": "0189c4f2-7d3a-7b1e-9c5d-2f6a8b0e1d34"
  }
}
```

**Comment 1: the shape is right.** `attributionProjectPolicy` is an object whose single field, `default`, is a string holding the Project's UUID or ID. It needs Claude Code v2.1.305 or later and has no default value.

**Comment 2: the file is wrong.** This key counts only in managed settings, which the organization deploys. Claude Code ignores it in project, user and local settings, in `--settings`, and in the user-writable HKCU registry on Windows. Move the same JSON to `managed-settings.json`.

**Comment 3: a default doesn't enforce anything.** Claude Code sends it under the same conditions as `attributionProject`, and only when no earlier source has a valid value. To keep developers from naming another Project in their settings files or `--settings`, deploy this instead:

```json managed-settings.json
{
  "attributionProject": "0189c4f2-7d3a-7b1e-9c5d-2f6a8b0e1d34"
}
```

A developer can still override it by setting `CLAUDE_CODE_ATTRIBUTION_PROJECT` before starting Claude Code.

**Comment 4: check who can open the Project.** When Claude Code sends a Project that a person can't open in claude.ai, that person's usage might be reported with no Project. The description of this change should also say that usage by Project is self-reported: developers can pick the Project, and Anthropic doesn't verify that their work belongs to it.